A trucking fleet's fuel-price agent runs in a Kubernetes pod. The operations engineer wrote a strict NetworkPolicy and considers the browser sealed off, though its debugging port is listening on localhost inside the container.

The policy doesn't cover that port. This applies to any agent built on the browser toolset, the beta class in the Claude Platform Python and TypeScript SDKs that drives a browser for Claude. A Kubernetes NetworkPolicy and a cloud firewall are both enforced outside the browser's container, so neither sees loopback (`localhost`, `127.0.0.1`) inside it.

With only those rules in place, a page can reach anything listening on loopback. A DevTools port is one such listener: it lists the browser's open tabs along with the address that controls each tab. The engineer should keep the NetworkPolicy for outbound hosts and treat loopback as a gap it leaves open.